**Reacting to a file edit whatever caused it**

A project configuration file can be modified by Claude's `Edit` and `Write` tools, by a script launched through `Bash`, or by some program that has nothing to do with Claude Code. If you want environment variables reloaded in all of those cases, the trigger has to observe the disk. Claude Code provides one: it monitors the files on its watch list with a filesystem watcher, independent of tool calls, and fires the `FileChanged` hook event when one of them changes.